Production for a ticket-resale pricing tool runs Python 3.13, yet the version check at the top of the agent's log reports 3.11. The developer is about to add a step that downloads a newer interpreter. That step is unnecessary in a cloud sandbox of Claude Managed Agents (beta), the Anthropic-managed Linux container behind `cloud` environments. Python 3.10, 3.11, 3.12 and 3.13 are all installed there.

The log shows 3.11 because `python3` runs the default version. Any other version runs under its own command:

```bash
python3 price.py      # Python 3.11, the default
python3.13 price.py   # Python 3.13
```

The fix is to have the agent call `python3.13`. For dependencies, pip, uv and Poetry are already present. Common pre-installed libraries such as pandas belong only to the default `python3`, so 3.13 does not have them.